**`/claude-api` in the Daily brief quickstart's CLAUDE.md**

`/claude-api` is the first thing that the Daily brief quickstart's CLAUDE.md tells Claude to invoke when a user asks to set the project up, get it working or debug it. Invoking it loads the Managed Agents reference, which covers deployments, memory stores, vaults, webhooks and permission policies. CLAUDE.md says to use that reference as the source of truth for any field being edited, and adds: "Don't guess field names."